**Are MCP task notifications just diffs, like "status changed," that I have to merge into my cached copy?**

They're full snapshots. In the MCP Tasks Extension (SEP-2663, created 2026-04-27), every `notifications/tasks` notification carries a complete `DetailedTask`, the task object for the current status, identical to what `tasks/get` would have returned at that moment. A completed task even includes its final `result`:

```json
{
  "jsonrpc": "2.0",
  "method": "notifications/tasks",
  "params": {
    "taskId": "786512e2-9e0d-44bd-8f29-789f320fe840",
    "status": "completed",
    "createdAt": "2025-11-25T10:30:00Z",
    "lastUpdatedAt": "2025-11-25T10:50:00Z",
    "ttlMs": 60000,
    "pollIntervalMs": 5000,
    "result": {
      "content": [
        {
          "type": "text",
          "text": "Operation completed successfully."
        }
      ],
      "isError": false
    }
  }
}
```

Since nothing is left out, your client can handle the notification's params the same way it handles task data from a poll, with no merging step.